The Inference hooks circuit breaker, which stops enforcement after sustained failures of a Claude Enterprise organization's AI security server, is shared by all check types. Failures from file checks (a beta feature) add to the same breaker that failed prompt checks and failed tool call checks feed. Once it trips, checks of every kind stop together: files, prompts and tool calls all cease going to the server for a verdict.